**Hi! My model is on the bedrock-runtime list for Claude's async tools. Any other catches before I start wiring up my slow data-export tool?**

There are two, and a supported model doesn't remove either one. The first concerns the operation you call: on Amazon Bedrock (bedrock-runtime), async tools work through InvokeModel only. Converse doesn't offer them, so an agent that needs the feature has to send its requests with InvokeModel. The second concerns location: async tools on bedrock-runtime are not available in AWS GovCloud, even through InvokeModel.

Once both conditions are met, usage follows the Messages API pattern. Declare the wait tool in `tools`, answer the export call with a `tool_result` block whose `status` is `"running"`, and send the final result when the export finishes.